Tomás is building a storefront and needs the local development server running while Claude fixes a checkout bug. The server never exits, so he fears that starting it will hold up everything else in the session.

Background commands solve this. Claude Code, Anthropic's terminal coding tool, added them in version 1.0.71. Pressing Ctrl-b runs any Bash command in the background, so Claude can keep working while that command continues. The Claude Code changelog calls the feature "great for dev servers, tailing logs, etc.", and Tomás has both cases. He presses Ctrl-b to send the development server to the background. When he later wants to follow the application log while reproducing the bug, he uses the same key for the command that tails it. Claude carries on with the checkout fix in the meantime.